A developer on a ski-resort concierge app is building a small table that sorts each access right her services use into "only looks" and "changes something." She has been classifying them one by one from memory.

Claude Models on Google Cloud (Anthropic managed) makes the sorting mechanical. Its Google Cloud IAM permissions, from the `claude.googleapis.com` service, are written in the short form `resource.verb`. The first half names the thing being accessed, and the second half names the action. Permissions whose verb is `get` or `list` are the read-only ones.

So `files.list` and `models.get` go in her first column, while `messageBatches.cancel` and `files.delete` go in the second. `messages.countTokens` also goes in the second, since its verb is neither `get` nor `list`. She adds a column for scope, because each permission is checked either on a workspace or on the Anthropic organization; `usageAnalytics.list`, for example, is an organization-level one.